A support operations lead, Marcus, has a spreadsheet of the abilities his staff bring, such as languages and product knowledge, and wants a script that keeps Zoom's list of them current. The Zoom Contact Center API handles this through skills, as laid out in the endpoint inventory of the Zoom plugin in Anthropic's knowledge-work-plugins repository.

One path serves the whole collection: GET lists skills and POST creates one. A second path, ending in the skill's ID, serves a single record, which GET reads, PATCH updates and DELETE removes. Paths are relative to `https://api.zoom.us/v2`, and the operation IDs appear on the right.

```
GET    /contact_center/skills            listSkills
POST   /contact_center/skills            skillCreate
GET    /contact_center/skills/{skillId}  getSkill
PATCH  /contact_center/skills/{skillId}  skillNameUpdate
DELETE /contact_center/skills/{skillId}  skillDelete
```

The update call is named `skillNameUpdate`, although its summary reads simply "Update a skill".